Few users of a museum's Android app ever join its live curator talks. The app's developer would like to move the Zoom code into a separate piece and has found a community workaround that claims to do so.

That idea relies on Android Dynamic Feature Modules. The Zoom plugin's SDK Size Optimization guide, in Anthropic's `knowledge-work-plugins` repository, lists them among the approaches that do not work, and says Zoom has confirmed that it does not support them for its SDK. The guide names three problems: resource linking errors occur, `Resources$NotFoundException` is thrown at runtime, and community workarounds are unsupported and may break.

For Android, the Zoom-recommended methods in the guide are filtering CPU architectures with `abiFilters 'arm64-v8a'` in `build.gradle` and distributing through the Play Store as an Android App Bundle.